**Two delegation patterns side by side: research and engineering**

Claude Managed Agents (beta) lets a lead agent delegate to other agents within one multiagent session. Each delegate works in its own thread with a fresh context window, and only its report returns to the lead. Research and engineering work use this differently, and both suit tasks that split into independent pieces. Neither is meant for an agent that answers one question at a time.

| | Research pattern | Engineering pattern |
|---|---|---|
| Lead model | `claude-opus-5-6` | `claude-opus-5-6` |
| Delegates | a worker on `claude-haiku-5-5` | a reviewer and a test writer on `claude-sonnet-5-6` |
| Handed off | reading-heavy questions | review passes and test writing |
| Kept by the lead | verification, final synthesis | the change, the fix, the summary |

In research, the aim is to put bulk reading on the cheaper model. The `multiagent_20261001` block has a `subagents` part for threads and a `workflows` part for workflow runs, which handle jobs with many pieces. Each part carries a separate `predefined_agents` list and `inline_agents` setting. The worker's ID appears in both lists, with `"inline_agents": {"type": "disabled"}` in each, so reading reaches the worker by either route. The lead enables `web_fetch` and `web_search` in the `configs` of its own `agent_toolset_20260401` to verify sources, and it spawns a copy of itself only when a sub-analysis needs its full capability.

In engineering, the aim is to apply different skills. The lead writes the code change, gives an identical brief to several read-only reviewer threads, and gives the test writer a brief that stands alone. When reports come back, the lead removes duplicate findings and checks each one against the code before it writes the fix and the summary.